# Decision guide: which result to send for a browser use call

For every `tool_use` block that Claude returns while using the browser use tool (`browser_toolset_20260801`), your application has to choose a handler and a result. The individual browser actions, such as `navigate` or `left_click`, are called members. Work through these questions in order.

**1. Whose call is it?** Look at `toolset_name` and `name` together. A custom tool declared in the same request may have the same name as a member, so `name` by itself can send a block to the wrong code. The remaining questions cover blocks whose `toolset_name` is `"browser"`.

**2. Has an earlier call in this turn already failed?** If so, don't run this one. Claude planned it on the assumption that the preceding actions worked. This is the halt rule, and its reply is `is_error: true` with this exact text:

```
Not executed: an earlier action in this turn failed.
```

**3. Is the member missing from your implementation, or disabled?** Send an error result for the block. Silently discarding it is the wrong response.

**4. Did the call fail when you ran it?** Set `is_error: true` and describe the failure in text. Every block after it in the turn now falls under question 2.

**5. Did it succeed?** Then `content` is either a string or a list of content blocks, depending on the member.

| Member | What goes in `content` |
|---|---|
| `read_page`, `left_click`, `type` | Text |
| `navigate` | Text, plus a `browser_state` block |
| Tab-management members | Include a `browser_state` block |
| `screenshot` | An image block |

The image block has `"type": "image"` and a `source` object holding `"type": "base64"`, `"media_type": "image/png"` and the encoded picture in `data`. A `browser_state` block reports tab state, such as the tab that a navigation loaded.